**The `budget-impact` command in the chief of staff agent**

The anthropics/claude-cookbooks repository holds a set of recipes for building agents with the Claude Agent SDK, and one of its examples is a chief of staff agent. That example includes a custom slash command called `budget-impact`, defined in the Markdown file `claude_agent_sdk/chief_of_staff_agent/.claude/commands/budget-impact.md`. The file opens with front matter, a block of fields between two lines of dashes:

```
---
name: budget-impact
description: Analyze the financial impact of a decision on budget, burn rate, and runway
---
```

Below the front matter comes the prompt. Its first line hands the work to a subagent, meaning a separate agent that takes on a delegated job:

```
Use the financial-analyst subagent to analyze the budget impact of: $ARGUMENTS
```

`$ARGUMENTS` is a placeholder that stands for the decision to be analyzed, so the same prompt serves for different decisions.

The prompt goes on to request a comprehensive analysis with six parts. The first is total cost, covering both one-time and recurring costs. The second is the impact on monthly burn rate, the pace at which money is spent each month. The third is the change in runway, the time that the available money will last, expressed in months. The fourth is an ROI (return on investment) analysis, which is requested only if applicable. The fifth and sixth are alternative options to consider and risk factors. Burn rate and runway, both named in the description, therefore each have a numbered item of their own.